**Q: Old notes of mine mention Claude Code tools named View and LSTool. What are those, and why don't the names match later docs?**

They are earlier names for Claude Code's tools. Version 0.2.82 renamed tools for consistency, and the changelog gives two examples: LSTool became LS, and View became Read. The entry ends with "etc.", so those two were not the only renames. Notes that use View or LSTool reflect the naming from before 0.2.82.

The other change in that release was support for the `--disallowedTools` flag.